A STOP result from the use-case-triage skill, part of the privacy-legal plugin in Anthropic's claude-for-legal repository, names the specific privacy policy commitment or principle in conflict and says one of two things has to change. Option A redesigns the activity so it doesn't create the conflict. Option B updates the privacy policy to cover the processing, which requires reviewing whether the update is itself consistent with lawful basis. The skill adds, "Don't offer a path forward if there isn't one," and tells Claude to say so when the processing can't be reconciled with stated commitments or lawful basis.